**Choosing which sites Claude Desktop's browser may open**

A retail chain's support manager keeps emailing staff a list of the few product and supplier sites that Claude should browse. The administrator would rather set the list once in configuration.

Claude Desktop v2.2553.0 (2026-09-17) added four MDM keys (names for plist or registry deployment) for its built-in browser:

- `builtinBrowserEnabled`, a boolean, allows the built-in browser.
- `builtinBrowserDefaultDomainPolicy` sets the default site policy, `allow` or `block`.
- `builtinBrowserAllowedDomains` is a string array of allowed sites.
- `builtinBrowserBlockedDomains` is a string array of blocked sites.

For a short approved list, the administrator enables the browser, sets the default policy to `block`, and fills in the allowed sites. In local-file or bootstrap remote configuration, the four values live under `builtinBrowser`, where each `<string>` stands for a site:

```json
{
  "builtinBrowser": {
    "enabled": true,
    "defaultDomainPolicy": "block",
    "allowedDomains": ["<string>"],
    "blockedDomains": ["<string>"]
  }
}
```